**Q: I'm assuming the S&P Global earnings preview skill keeps a link to whatever article a finding came from. Is that right?**

Yes. The `earnings-preview-single` skill, part of the partner-built S&P Global plugin in Anthropic's `anthropics/financial-services` repository, states that every result from the Kensho Grounding `search` tool includes a source URL for the underlying article, report or data page. It requires Claude to record that URL alongside each finding and labels the rule critical. In the findings file, `/tmp/earnings-preview/kensho-findings.txt`, each finding therefore has its own URL line:

```
FINDING_1: [key finding or excerpt]
URL_1: [source URL from search result]
SOURCE_1: [publication name, date if available]
```